**I want a Claude Managed Agents agent that reads PDFs and drafts Word documents. Where do I register those abilities before I can reference them?**

Nowhere. Anthropic's pre-built skills already exist in every workspace, so you skip creation and list them on the agent. Each entry uses `"type": "anthropic"` and a short name as `skill_id`: `pdf` for PDF, `docx` for Word, `xlsx` for Excel, and `pptx` for PowerPoint. With the Python SDK:

```python
import anthropic

client = anthropic.Anthropic()

agent = client.beta.agents.create(
    name="Document Drafter",
    model="claude-opus-5-6",
    system="You read PDFs and draft Word documents.",
    skills=[
        {"type": "anthropic", "skill_id": "pdf"},
        {"type": "anthropic", "skill_id": "docx"},
    ],
)
```

An Excel entry would read `{"type": "anthropic", "skill_id": "xlsx"}`. Claude Managed Agents is in beta, and on Amazon Bedrock agents get skills from folders.